After retiring from nursing, Tom downloaded the Claude mobile app to help plan a garden, only to be blocked by a message about being too young. He is decades past 18 and wants to know whom to ask about the mistake.

Tom should contact the appropriate support team for his device. Claude requires users to be at least 18, and the mobile app shows this message when the app store on the device, the App Store or Play Store, has identified the user as under 18 from their account information. A person who believes that age was reported incorrectly has to take it up on the device side, because Anthropic has no access to app store account information and cannot change it. The age in question is managed through Tom's Google account or Apple Account.